**Five platforms, four availability states**

Claude can be reached through several provider platforms, and they do not all offer the same features. The five that are usually compared are the first-party Claude API, Claude Platform on AWS, Amazon Bedrock, Google Cloud Vertex AI and Microsoft Foundry. On each one, a feature has one of four states:

- **GA**: generally available.
- **Beta**: offered as a beta.
- **Not supported**: the platform does not have the feature.
- **Unconfirmed**: support has not been verified either way.

Message threads show how far the states can spread. They are in beta on the first-party Claude API, Claude Platform on AWS and Foundry, and they are not supported on Bedrock or Vertex AI.

Two pairs of names are easy to confuse. Claude Platform on AWS is operated by Anthropic and has same-day parity. It is a different platform from Amazon Bedrock, and its feature availability is tracked separately. For example, `inference_geo` works on Claude Platform on AWS and does not work on Bedrock.

The second pair is on Google Cloud. Anthropic's docs refer to Claude on Vertex AI as "Claude Models on Google Cloud (Google managed)". An offering with a nearly identical name, "Claude Models on Google Cloud (Anthropic managed)", is separate, and its availability is described on its own. What holds for Vertex AI should not be assumed to describe it.

Before writing code for Bedrock, Vertex AI, Foundry or Claude Platform on AWS, look up each feature the code depends on. If the target platform does not support one, either use the first-party Claude API or solve the problem with a different approach.